# Questions and answers: a Claude Code session that grows past 200K

**I set `CLAUDE_CODE_DISABLE_1M_CONTEXT=1`. Why can my conversation still exceed 200K?**
One cause is a beta request. If a `context-1m` beta is requested through the `ANTHROPIC_BETAS` variable or the `--betas` flag, and the model accepts that beta, Claude Code still asks the API for the 1M window. When nothing compacts the session at 200K, the limit is not in effect.

**Does Claude Code tell me?**
Yes. It issues a warning that begins `CLAUDE_CODE_DISABLE_1M_CONTEXT is set, but the 200K limit isn't enforced for <model>`. The meaning is that the session has no compaction threshold at or below 200K.

**Why didn't I see the warning in my terminal?**
Only non-interactive mode with text output prints it on stderr. Interactive sessions, background sessions, and runs with `--output-format json` or `stream-json` write it to the debug log. Start Claude Code with `--debug` and read `~/.claude/debug/<session-id>.txt`. Interactive sessions printed it on stderr at startup before v2.1.305.

**How do I make the cap hold?**
Give auto-compaction an explicit boundary so that it compacts at 200K:

```bash
export CLAUDE_CODE_AUTO_COMPACT_WINDOW=200000
```

Setting `autoCompactWindow` to `200000` is the alternative to the variable.

**What if I actually want the larger window?**
Unset `CLAUDE_CODE_DISABLE_1M_CONTEXT`, and the session uses the model's full window. The warning reports only that the 200K limit isn't enforced.